**Q: Since subagents in Claude Code run separately, their work doesn't count against my usage limits, right? And do they skip my permission settings?**

Neither is true. A Claude Code subagent, a specialized assistant that handles a delegated task, sends its own requests, and those requests count toward the same usage limits as your main conversation. It also runs under your permission rules.

What is separate is the working environment. Each subagent gets its own context window, a custom system prompt and specific tool access. Delegating therefore keeps bulky output out of your main conversation's context, but the subagent's requests still draw on your usage limits.